**Q: Once the breakout rooms are up and running, which part of Zoom's Windows SDK lets me send a message to all rooms or see when somebody's asking for help?**

That work belongs to the Admin role, exposed through the `IBOAdmin` interface. In the Zoom Windows Meeting SDK, breakout room features are divided among five roles, and Admin has four capabilities: it manages running breakout rooms, receives help requests, assigns users and broadcasts.

The breakout rooms guide in the partner-built Zoom plugin (Anthropic's `knowledge-work-plugins` repository) lists Admin among the typical roles of both the host and a co-host. Your app obtains the interface when the SDK calls `onHasAdminRightsNotification(IBOAdmin* pAdminObj)` on your `IMeetingBOControllerEvent` listener. The help requests that an admin receives come from users holding the Attendee role.